Bigdata.com presents competitor tracking as one of its uses in Claude. Its Claude marketplace listing says that users can track competitors across news, filings and sentiment while the signal is still forming, and it introduces the idea with the line "Know their move before the press release." The promise of early signals is Bigdata.com's own claim.